**Q: I generated an environment key in the Console for my Managed Agents self-hosted worker, and I expected to reuse it now that we've moved to Claude Platform on AWS. Why won't it authenticate?**

Console-generated environment keys don't work against the AWS endpoint. On Claude Platform on AWS, a Managed Agents self-hosted worker authenticates in one of two ways: with IAM and SigV4 (AWS request signing), or with an API key from the AWS Console. Alongside that, it needs the managed policy named `AnthropicSelfHostedEnvironmentAccess`.

Mind the two similar names: an AWS-Console API key is accepted, and a Console-generated environment key is not. Replace the environment key with one of the two supported methods and confirm that the managed policy is in place. Worker authentication is one of three Managed Agents differences from the first-party Claude API.